**How can I see who belongs to one of our RBAC Groups through the API?**

Send a `GET` request to `/v1/organizations/rbac_groups/{rbac_group_id}/members` on the Claude API. This endpoint is called List RBAC Group Members, and it returns the members of the RBAC Group whose ID you put in the path. Each member comes back as an entry in the response's `data` array, and results are paginated, 20 per page unless you set `limit` to another value. One condition applies before you start: the RBAC Groups API, including this endpoint, is offered only to Claude Enterprise organizations. If your organization is not on Claude Enterprise, this route is not open to you.